**What does `session.thread_status_idle` tell me?**

*This event turned up while I was logging a subagent's stream in Claude Managed Agents. Is it an error, or did my subagent stall?*

Neither. `session.thread_status_idle` is emitted when a session thread's turn completes and the thread goes idle. In a multiagent session, where every thread has its own event stream, it is the event to exit on when reading a thread stream. In a Python `match event.type` loop:

```python
case "session.thread_status_idle":
    break
```

Keep it distinct from `session.status_idle`, which ends a read loop on the session-level stream. If you opted in to event deltas (beta live text previews), render the buffered `agent.message` as the final text rather than keeping the accumulated preview.